Nadia's localization team added a glossary lookup for Claude through a Claude Code mod, with a careful description of when it applies. She has taken to naming the tool in every prompt, and she wants Claude to consider it on each turn without the reminder.

MCP tool search can defer a tool that a mod registers. When it does, Claude sees the tool's name but not its description until it searches for it. Adding `isDeferred: false` to the `$.tool.register` registration loads the full tool upfront:

```javascript
on('session.start', async ($, e, next) => {
  await $.tool.register({
    name: 'glossary',
    description: 'Look up the approved translation of a product term',
    inputSchema: { type: 'object', properties: { term: { type: 'string' } }, required: ['term'] },
    isDeferred: false,
  })
  return next(e)
})
```

The field requires Claude Code v2.1.293 or later. Earlier versions ignore it, so the tool can still be deferred for a teammate on an older build.